**The Request button and `claude.ai doesn't list`**

A **Request** button on claude.ai, or a note saying who can add the connector, means the MCP server has a verified listing that your Team or Enterprise organization has not added yet. People able to add connectors can add and connect it straight from the listing; everyone else clicks **Request** or asks an Owner. If Claude Code is still waiting in the terminal, Enter stops it with the message `claude.ai doesn't list`. Once the organization adds the connector, rerun `claude mcp add --web`, which needs v2.1.332 or later on these plans.